`evaluate_integration()`, `get_marker_genes()`, `quick_clustering()` and `save_results()` belong to `scripts/model_utils.py` in the scvi-tools skill, which ships in Anthropic's bio-research plugin for single-cell analysis. `evaluate_integration()` computes integration metrics. `get_marker_genes()` extracts differential expression (DE) markers. `quick_clustering()` runs neighbors, UMAP and Leiden together. `save_results()` saves the model, the data and the plots.